**Q: I assumed any Claude Desktop export zip could be loaded on any machine. Mine gets rejected with "That export was made in another organization." Why?**

In Claude for Government, an export zip file is tied to the tenant where it was made. The zip file carries that tenant's ID as a label, and the import checks that the label matches the tenant you're signed in to in Claude Desktop.

The message "That export was made in another organization" means the check failed: this zip file wasn't exported in your current tenant. To complete the import, choose a zip file that was exported in the tenant you're signed in to.